**The response type for member preferences in Anthropic's Compliance API**

A member of an organization can write personal preferences in their settings, and Anthropic's Compliance API has a response object that holds those preferences. The object comes back from a beta endpoint, whose job is to list the personal preferences of the organization's members and which is called with the GET method:

```
GET /v1/compliance/organizations/{org_uuid}/user_preferences
```

The name of that response object is `UserPreferenceListResponse`.